Topic-based organization is a pattern for the skills in a Claude Code plugin in which each skill covers one specific topic. Every skill gets its own directory under `skills/` containing a `SKILL.md` file. The plugin-structure skill's `component-patterns.md` reference recommends it for knowledge-based skills, educational or reference content, and broad applicability. Its example includes these skills:

```
skills/api-design/SKILL.md
skills/error-handling/SKILL.md
skills/testing-strategies/SKILL.md
skills/performance-optimization/SKILL.md
```